A junior developer has just opened her first pull request (PR) at a company that uses automated review, and she wants to know what will appear on it and how seriously to read it. The company uses Code Review in Claude Code. When a PR is opened, Code Review dispatches a team of agents. They look for bugs in parallel, verify the bugs they find to filter out false positives, and rank what remains by severity. The result lands on the PR in two forms: a single high-signal overview comment, and in-line comments attached to specific bugs. She can start with the overview comment for the whole picture and then work through the in-line comments beside the code they concern.